**Q: In what order do things usually happen when a Claude API agent has web search and code execution, and where does the Python actually run?**

The typical sequence has two steps and an optional third. Claude searches first to collect data. It then runs code to process what it found. If that first pass reveals a gap, such as one company missing from an earnings comparison, it may search again to fill it. The second search is optional and depends on what the first round surfaced.

As for location, the code execution tool runs server-side. Your application has no client-side sandbox to manage for this pairing. That differs from the bash and text editor tools, which are client-executed.